An IT administrator whose company already tracks its work on monday.com is asked by leadership to list the ways staff could use Claude there. Per an August 2026 claude.com article, customers use Claude inside the monday platform through four capabilities. The first is monday Agents, for building custom agents with prompts and choosing Claude as the model. The second is Bring Your Own Agent (BYOA), which lets Claude Managed Agents join the platform. Third come Pre-built Agents, found in the monday Agents Store, which turn Claude plugins into specialized teammates. The fourth is the Claude Coding integration, where teams connect Claude in the monday dashboard and then plan and assign tasks to agents.